A laundry pickup service verifies the tokens from its Claude login with a call that passes in only the token, the keys and the algorithm. Expired and tampered tokens get rejected, yet nothing confirms who issued a token or which app it was meant for.

This gap is common when validating the ID token, the signed JSON Web Token (JWT) from Sign in with Claude (a Beta Service, so its details can change). Most JWT libraries check the signature on their own, and also that `exp` is in the future. Many check `iss` and `aud` only when the caller supplies the expected values.

So the developer supplies both. The expected `iss` is `https://identity.anthropic.com/users`, and the expected `aud` is the laundry app's own client ID. A token that differs on either claim must be rejected. The `nonce` claim is separate: the app compares it in its own code.